**Q: Odd one: the same broken `--agents` JSON fails on a fresh Claude Code launch but goes through with `--continue`. Does resuming always skip validation?**

It depends on how the value is supplied. With `--resume` or `--continue`, Claude Code doesn't check an inline JSON value for `--agents`, so the session starts. A value read from a file is different: it is checked on every launch, resumed sessions included. The file form is available with `--print` (`-p`) from v2.1.281.

A successful `--continue` therefore tells you nothing about whether your inline subagent definitions are valid. On a fresh launch with v2.1.242 or later, outside safe mode, an invalid value makes `claude` print `Error: Invalid --agents configuration:` and exit with code 1.